"At what point does the brewery start paying instead of us?" The question comes from the accountant at a company whose production-planning tool uses Claude for craft breweries. The developer had guessed it was the moment someone clicks the link button.

With Linked billing on Claude Platform OAuth, the click only starts the process. Two steps have to finish. Someone with the Admin or Billing role in the brewery's Claude organization approves the product's OAuth app on `auth.claude.com`. The product's back end then exchanges the returned one-time code for the connection's ID and OAuth tokens. After that, Anthropic can bill the brewery's organization for requests that the back end makes for the brewery.

The brewery's organization must pay Anthropic directly, and the service is a beta whose behavior can change.